**Our tutoring app runs on `claude-sonnet-5-6`. That's also the balanced choice for a judge, so I can just point the grading call at it too, right?**

Not in this case. In an eval, the judge is a second Claude call that grades what your app produced, and it should not be the exact model under test. Since your app's answers come from `claude-sonnet-5-6`, choose a different model for grading. `claude-haiku-5-5` fits if you want cheap, fast grading that can run on every pull request. `claude-opus-5-6` fits if the criteria for a good explanation are nuanced enough that a weaker judge would miss the point. The rule holds for a judge that scores single outputs against a rubric and for one that compares two outputs.